A QA engineer on a spreadsheet-analysis tool wants an automated test that flags whenever the app's history edits cause Claude's earlier reasoning to be discarded. She tries building it on the call that measures request size, hoping to avoid generating replies, and finds nothing in the response to assert on.

The list she needs is `input_transformations`, an array whose entries give the `type`, `path` and `reason` for each dropped thinking block. Token counting on the Claude API doesn't return it. It omits dropped blocks from the count without identifying them.

A Messages request supplies the list. In the Python SDK, call `client.beta.messages.create` on a model such as `claude-opus-5-6`, with `betas=["thinking-binding-controls-2026-08-01"]` and `prefix_mismatch_behavior` set to `"drop_block"` in `thinking.block_binding`. Read `response.input_transformations`, and fail the test only on entries whose reason is `prefix_binding_mismatch`, which means content before the block changed.